The SHA-1 thumbprints `0D7581D2C51C59DF686C3000C70BF543F9F6C6CB` (issued October 2025) and `60C2D9C51F09822FFF4F194DE9EEDB67451292D1` (issued October 2026) identify the Anthropic certificates to allow for the Windows agent helper, the binary through which Claude Desktop on third-party (3P) runs chats, tasks, and Code sessions. With Defender ASR, covering both can take two entries, plus a new one each time Anthropic renews its signing certificate. That is the case when the entries are Microsoft Defender for Endpoint certificate indicators, because each indicator matches a single certificate and doesn't match on the publisher name.